**Q: Fast sanity tests for a Zoom Meeting SDK build on React Native?**

The partner-built Zoom plugin for Claude offers three in its Meeting SDK React Native preflight runbook, under the name quick probes. Check first that initialization and authentication succeed before the app makes any attempt to join or start a meeting. Next, confirm that the join or start flow completes once on the target platform, with no stale state left over. Last, verify that the core media controls, which the runbook lists as audio, video and share, respond to the events you expect. These probes come after the five confirmation steps and before the runbook's decision tree.